**Keeping a staff-only MCP server limited to staff**

An outsider may be able to create an account with the service that handles sign-in for your MCP server, since many identity providers accept sign-ups from anyone. For a server meant only for staff who use it through Claude, the code must verify that each signed-in person is a member of a staff group. More generally, deciding what a person may see or change falls to the code that you write for the server. This responsibility comes with choosing OAuth, the sign-in option in which each person uses their own account.